The restart command has just been issued at an auction house, whose lot-description agent runs on self-hosted Claude Managed Agents. The developer took the PgBouncer connection pooler out of transaction mode to prepare for 0.20.0. She wants proof that things still work, and she wants her old pooling setup back eventually.

For proof, she waits for any restart to finish and then starts a session to check that the servers work. The check is the same whether she moved to a direct database connection or to PgBouncer's session mode.

Transaction mode can come back, under two conditions. She must be sure that she'll keep 0.20.0, and PgBouncer must be 1.26 or later. On an earlier PgBouncer in transaction mode, 0.20.0 can end agents' sessions permanently. The old release can stall behind 1.26 or later, which is why the return waits until she no longer expects to roll back.